**Avoiding the wait for copied text**

If a prompt asks Claude to send back whole passages in their new order, the calling code waits while Claude reproduces large amounts of text. Only the ordering is needed, so that copying is wasted time. Claude Academy's "Claude with Amazon Bedrock" course solves this in its re-ranker, the function that has Claude sort search results by relevance: every text chunk gets a unique ID beforehand, and Claude replies with just the IDs, correctly ordered.